**Q: New to this. One of our platform's customers doesn't qualify for Enterprise Frontier Safeguards. Do I just skip making a user profile for them?**

They still need one. If an end customer isn't eligible for Enterprise Frontier Safeguards (EFS), or you give them neither EFS nor zero data retention (ZDR), create a Claude Platform user profile for them unless they already have one. Leave that profile unmarked, meaning you don't apply the eligibility mark to it.

Each of the customer's requests includes the profile's ID, and you route those requests through your workspace without EFS. Before sending any, check whether Access Transparency is on for that workspace or your whole organization. If it is, Anthropic can refuse the requests, so talk to your account team first.